**Finding every caption language that a Zoom meeting supports**

A developer who needs all the language options for a given meeting should ask the SDK for them, since the ID table in the Zoom plugin's Windows Meeting SDK captions guide (anthropics/knowledge-work-plugins) holds the common languages. The guide points to a pair of calls for the complete set supported in that meeting. Spoken languages come from `GetAvailableSpokenLanguageList()`, and translation languages come from `GetAvailableTranslationLanguageList()`.